**Why is "don't ask again" missing from a Claude Code permission prompt?**

*Some permission dialogs offer "don't ask again" and some don't. Seems inconsistent.*

One reason is deliberate. Claude Code 2.1.235 (August 18, 2026) improved permission dialogs so that "don't ask again" is withheld whenever the contents of the request cannot be displayed in full. The same release made the dialog's display text and its "don't ask again" options always match what the grant would actually cover, so the wording you approve reflects the permission you give. If a prompt couldn't show everything it was asking about, expect that option to be absent on 2.1.235 and later.